A Windows developer who wants Zoom meeting video drawn inside a Win32 window that the app itself creates can follow a C++ walkthrough covering that case. The SDK renders video into an `ICustomizedVideoContainer`, one element tracks the person currently speaking, gallery elements show each participant, and `ICustomizedShareRender` takes care of shared screens. The walkthrough is titled "Custom UI Video Rendering" and belongs to the Zoom Meeting SDK (Windows) skill in the partner-built Zoom plugin, published in Anthropic's knowledge-work-plugins GitHub repository.